**Q: Some transactions in our date range are one-sided, and a colleague hand-priced a few legs last month. How does the ASC 845 swap skill for TRES Finance treat those?**

The tres-asc845-swap-reprice-skill, in the TRES Finance plugin for Claude Code, has a rule for each situation. A transaction with only outflows or only inflows is skipped, because it is not a complete swap. A subtransaction that already has `isManualFiatValue == true` is flagged for user review, since that value shows it was manually repriced before. The preview that the skill presents before execution also includes a count of the already-manually-priced subtransactions being overwritten, and no mutations run without the user's explicit confirmation.